Behind a Claude apps gateway, long thinking can end in a proxy timeout, and Claude Code ties one message to that case. The same message otherwise relates to Claude Code's streaming idle watchdogs, and its text reports that a response stream went idle without any chunks arriving. The exact wording to recognize is `API Error: Stream idle timeout - no chunks received`.